**Q: What does Claude Admin get that Claude User doesn't?**

On Claude Models on Google Cloud (Anthropic managed), the predefined IAM role `roles/claude.admin` (Claude Admin) holds everything in `roles/claude.user` (Claude User), plus the permissions checked on your Anthropic organization. Examples of those extra permissions are `externalKeys.*` and `usageAnalytics.list`.

The dividing line is where a permission is checked. Claude User already has every permission on workspace resources, so on routes for messages, batches, files and skills the two roles can do the same things. They differ at the organization level.

One detail can mislead: `usageAnalytics.list` has a read-only `list` verb, but it is checked on the organization. The `get` and `list` coverage of `roles/claude.viewer` applies to workspace resources, so among the three predefined roles this permission comes with Admin.